High formality, medium energy and high technical depth form the tone mix for one sample piece of sales writing. In practice this means language that is structured and precise, confidence that stays measured rather than hyped, and content that covers specific features and return-on-investment (ROI) math. The sample with this profile is the fictional enterprise proposal executive summary in before-after-examples.md, a reference file of the brand-voice-enforcement skill in Tribe AI's Brand Voice plugin for Claude Cowork.